Given a similar spend, most tasks on Claude Opus 5 come out better with a little thinking than with none. Turning thinking off also carries a risk: the visible reply can occasionally contain a tool call written out as text, or internal XML tags such as `<thinking>`. One choice addresses both the budget and those artifacts, and it is the primary mitigation for them. Leave thinking enabled and reduce token cost through the effort parameter, for example by setting it to `low`.